Should the prompt be fixed, or the test script? A developer of a Claude-based board-game rules explainer can't answer, because her eval spreadsheet has a single score column and several rows simply read 0.

A score column can't show why a zero happened, and zeros with different causes need different handling. An eval runner for a Claude app therefore records a failure class on every failed attempt, chosen from four:

- refusal
- harness-or-serving error
- timeout
- genuine failure

For graded outcomes such as refusals, the class goes in `grade` or in the row's `meta`. Harness failures can go to an errors sidecar such as `errors.jsonl`, and they stay out of `results.jsonl`. With the class recorded, she can separate poor rules explanations from plumbing faults before she changes anything.